If a rule is pinned to a Slack channel's exact Claude Tag subject, tokens from work started in that channel may still arrive with another `sub` value. One reason is that the work runs in a code channel, meaning a Slack channel set aside for a single piece of work, which can use a subject different from its originating channel's. To learn the value these Federated agent access identity tokens carry, open the code channel's own console page or search your logs.